Checking pre-generated LP (limited partner) statements ahead of distribution is the task covered by one of the managed-agent templates that Anthropic publishes on GitHub in anthropics/financial-services. The statements come to the agent already produced, and the audit takes place in the window before they are sent out. That template is called Statement Auditor, and the repository identifies it by the slug `statement-auditor`.